Marking a tracked gap as closed, together with a resolution note, is one of the actions available in the Regulatory Counsel plugin (`regulatory-legal`) from Anthropic's claude-for-legal repository. The instruction Claude follows is short: "If `--close`: mark gap closed with resolution note." A user triggers it by passing the gap's ID after `--close` to the plugin's open gaps tracker skill, `/gaps`.

```
/gaps --close GAP-ID
```